Password resets, billing questions and order lookups can arrive in Hindi at one moment and Brazilian Portuguese the next. A business handling that mix can answer all of them from a single chatbot rather than one bot per language, because Claude's multilingual support lets one chatbot serve customers in many languages. Building such a bot is the subject of the Customer support agent use case guide on Claude Platform.